**Q: Endless 401s from one host. OAuth client credentials. Claude Code sessions behind the self-hosted Agent Proxy. Where do I look?**

Check two things. First, confirm that the machine running the self-hosted Agent Proxy can reach the OAuth token URL directly. The path that matters starts at the proxy's machine, so a successful test from your own computer doesn't settle it. Second, confirm that the client secret in the credential is current. These are the checks for repeated 401 responses from a host whose credential uses the OAuth 2.0 client credentials flow when the request comes from a session behind the proxy.